# Timeline: a late arrival in a Zoom Video SDK for Web session

This sequence traces a user who joins a session where two other people already have video on. It uses the pattern from the video-rendering guide in the Zoom plugin for Claude.

**Joining.** The app has built its client with `ZoomVideo.createClient()` and joins the session. No `peer-video-state-change` event arrives for the two people already on video, so the app has to render them manually.

**Own video.** Once joined, the app calls `client.getMediaStream()`, awaits `stream.startVideo()`, reads the current user from `client.getCurrentUserInfo()`, and awaits `stream.attachVideo(currentUser.userId, VideoQuality.Video_360P)`.

**A 500 ms pause.** After joining and starting its own video, the app runs the function below. It begins by waiting 500 ms so that the participant list can populate.

**The catch-up loop.** The app walks through `client.getAllUser()`, skips its own `userId`, and attaches video for everyone whose `bVideoOn` flag is true, which here means both earlier participants.

```javascript
async function renderExistingParticipants() {
  await new Promise(resolve => setTimeout(resolve, 500));

  const participants = client.getAllUser();
  const currentUserId = client.getCurrentUserInfo().userId;

  for (const participant of participants) {
    if (participant.userId === currentUserId) continue;

    if (participant.bVideoOn) {
      const element = await stream.attachVideo(
        participant.userId,
        VideoQuality.Video_360P
      );
      const container = document.getElementById(`video-${participant.userId}`);
      if (container) {
        container.appendChild(element);
      }
    }
  }
}
```

**Later changes.** When a remote user starts or stops video, a listener registered with `client.on('peer-video-state-change', ...)` receives `action` and `userId`. For `'Start'`, it calls `stream.attachVideo()` and appends the result to that user's container. For `'Stop'`, it calls `stream.detachVideo(userId)` and clears the container.